**Reusing generated chunk context for keyword search**

Kenji, a solo developer building a study assistant, already paid to have Claude write a short context note for every chunk before embedding. Now he wants keyword search too, and he assumes he has to generate a second set of notes.

He does not. In the Claude Cookbook guide "Enhancing RAG with contextual retrieval" (September 13, 2024), `ContextualVectorDB` is the Python class that stores the contextual embeddings along with per-chunk `metadata`, which includes both `original_content` and `contextualized_content`. The helper `create_elasticsearch_bm25_index(db)` feeds that metadata straight into the Elasticsearch index for BM25, a keyword ranking algorithm. One set of Claude-generated context therefore serves both the embeddings and the keyword search.

```python
def create_elasticsearch_bm25_index(db: ContextualVectorDB):
    es_bm25 = ElasticsearchBM25()
    es_bm25.index_documents(db.metadata)
    return es_bm25
```

Elasticsearch must already be running locally, because `ElasticsearchBM25` connects to `http://localhost:9200`.